**Read-only workspace folders in Claude Desktop**

Making a workspace folder read-only in Cowork became possible through managed configuration on 2026-08-06, with Claude Desktop release v1.26832.0. The restriction has a limit that administrators should plan for: Code applies it to file tools and nothing else. The value that requests read-only access is `ro`, set per folder entry in the enum subfield `allowedWorkspaceFolders[].mode`.